**First publish and refresh in Project Artifact: a comparison**

The Project Artifact plugin produces a tabbed project status page on claude.ai. Working with it involves two operations: creating the page, and refreshing it as the project changes.

| | First publish | Refresh |
|---|---|---|
| Trigger | The user runs `/project-artifact my-project` | The user says "refresh the artifact" |
| Gathering | The plugin gathers context from repos, docs, and trackers | The plugin re-gathers live state |
| Destination | A private artifact | The same URL as before |
| Result | A generated status page | A redeployed page and a delta summary |

What backs each artifact is a per-project config, which is stored on the user's machine. When the user asks for a refresh, the plugin collects the current state of the project again and redeploys the page without changing its address. A team therefore finds the latest status at a single stable link.

The delta summary is the plugin's report after a refresh. It covers only what changed since the last render and does not restate the whole project.

The page that the plugin generates is self-contained HTML. Its styles are all embedded inline, so it relies on no external dependencies. It works in light and dark mode and is fully responsive.